**I like to leave Claude Code working while I'm away from my desk, sometimes for days. Does the login running out affect that?**

It can, so renew your claude.ai login with `/login` ahead of time when you run sessions unattended. Two kinds of session are affected by an expiry:

- **Remote Control sessions** can stop working, and stay that way until you sign in again.
- **Background sessions in agent view** stop making progress, unless another credential is available for them to use.

Renewing before you leave avoids returning to stalled work. In Claude Code v2.1.318 or later, `claude auth status --text` prints a `Sign-in ends` line with the login's date range when a date is known. Sign in again before the earlier date.